**What's inside `transcripts` in a Get Review Case response?**

*The name made me expect conversation text. What does that field really hold?*

It holds identifiers. When you read a compliance review case through the Claude API's beta Get Review Case endpoint (`GET /v1/compliance/review/cases/{case_id}`), `transcripts` is an array, and its entries contain an `item_id` and a `user_profile_id`. With placeholder values, the field looks like this:

```json
"transcripts": [
  {
    "item_id": "item_id",
    "user_profile_id": "user_profile_id"
  }
]
```

A review case is a record of an organization's messages that Anthropic flagged and sent to the organization to review. It lists those messages by ID and leaves out their content, so you won't find conversation text in `transcripts`.